# Administrator's runbook: Claude API data arrangements for an organization

Organization admins on Claude Platform receive a few recurring requests about zero data retention (ZDR) and HIPAA readiness. Each entry gives the request and the action.

**"Turn on HIPAA readiness."** If the organization is eligible, open the Data privacy page of the Claude Console (`platform.claude.com/data-controls/privacy`), then review and execute Anthropic's standard BAA. Members who cannot open that page or find the option need an organization admin to do this for them. If the organization requires a negotiated BAA, contact the Anthropic sales team instead.

**"Do we need ZDR as well?"** No. HIPAA-ready API access is designed as an alternative to ZDR for organizations that handle protected health information (PHI). ZDR prevents prompts and responses from being stored at rest after the API response is returned, except where needed to comply with law or combat misuse. HIPAA readiness allows data to be retained with safeguards that protect PHI. The two cover different feature sets, so check each feature's rating for the arrangement in use.

**"Can unrelated projects share the HIPAA-enabled organization?"** They should not. Enforcement happens at the organization level, and non-HIPAA workloads might get `400` errors. Give them a separate organization. Remind teams that stay that a non-eligible feature remains outside HIPAA readiness even if its request succeeds, and must not receive PHI.

**"Do we have Legacy ZDR?"** The contract terms answer this, and the Anthropic account representative can confirm it.

**"Can data in a non-ZDR feature be deleted?"** Raise it with the account representative, who discusses deletion options for features that are not ZDR eligible.